Tickets are piling up at a logistics firm's help desk. Staff say that since this morning they have to sign in to claude.ai through the company login, while the developers who use the Console noticed no difference. Farah, who leads the help desk, suspects that someone changed a rule for one email domain.

The Claude Compliance API activity feed, `GET /v1/compliance/activities`, has a type for this: `org_domain_sso_enforcement_updated` (object `OrgDomainSSOEnforcementUpdated`). It records that a verified domain's single sign-on (SSO) requirement changed. The requirement is tracked per surface, with claude.ai and the Console reported separately, so one activity can show a change on one and none on the other.

```
GET /v1/compliance/activities?activity_types[]=org_domain_sso_enforcement_updated
```

The `domain` string names the verified domain whose requirement changed, which tells Farah whose sign-ins are affected. The `actor` tells her whom to ask about it.